A dietitian working with a rowing club has spent two evenings polishing long instructions for Claude and has not tested a word of them. He feels the first version has to be perfect before he runs it.

Claude Academy's "Claude with Amazon Bedrock" course recommends the opposite start to prompt engineering: write a simple, naive prompt to establish a baseline, meaning a first measured result that later versions are compared against. The course's baseline for a one-day athlete meal plan is one question followed by four inputs, written as a Python f-string in which `prompt_inputs` holds a test case's values:

```python
prompt = f"""
What should this person eat?

- Height: {prompt_inputs["height"]}
- Weight: {prompt_inputs["weight"]}
- Goal: {prompt_inputs["goal"]}
- Dietary restrictions: {prompt_inputs["restrictions"]}
"""
```

He evaluates something this plain first. A low score is expected, and it marks the point from which his improvements are measured.